**Briefing: Vambe's reported results with Claude**

*Subject.* Vambe is a Chilean startup whose Claude-powered platform automates sales conversations on WhatsApp and Instagram. All figures below come from the Claude Platform customer case study on the company.

*Reach.* More than 1,500 businesses across Latin America used the platform.

*Speed of adoption.* Vambe put Claude into production within two weeks. The path from decision to full deployment took three weeks.

*Most significant improvement.* The case study singles out AI-to-AI handoffs, meaning handoffs between the platform's agents. With Claude, multi-agent reliability rose to over 95%. The average number of agents per platform grew from 1.0 to 2.3. Co-founder Diego Chahuán summarized the change this way: "Claude turned our multi-agent architecture from a technical limitation into our main competitive advantage."

*Effect on Vambe's customers.* The case study links the reliable handoffs to measurable business impact across the customer base. Conversion rates were 40-60% higher than under the customers' previous sales processes, a baseline that includes both manual workflows and prior AI models. Customers could also handle two to three times more customer volume without changing their team size.

*Reading the numbers.* The reliability figure and the agent count describe Vambe's platform. The conversion and volume figures describe the businesses that use Vambe, and each is given as a range. The case study credits these outcomes to Claude without tying each figure to a specific model version.